Night-shift paramedic Callum is new to trading on Revolut X and tends to have his questions at odd hours. He would like to know whether the add-on he uses with Claude comes with any reference articles that can be browsed or searched.

The Revolut X plugin in the Claude marketplace, made by Revolut LTD., includes two knowledge base tools. A knowledge base, shortened to "kb" in the tool names, is a collection of reference articles.

```
list_kb_articles
search_kb
```

Going by the names, `list_kb_articles` suits Callum when he wants to see which articles exist, and `search_kb` suits him when he has a specific topic in mind. Both belong to the same plugin that lets users check balances, view orders, analyze markets and backtest trading strategies on Revolut X, all through natural language in Claude.